Quote-build, a skill in Anthropic's Claude for Manufacturing plugin, closes the indirect routes to a price while a required rate is unset. Standard cost may be cited only as a per-unit material basis, labelled standard, and is never extended by the job quantity into a total while labor or burden is blocked. Prior sales may be listed as history, one line each with order, date, quantity and price. They are never multiplied by the requested quantity, headed "unit price" or offered as a guide to the job. A request for "just a ballpark" or to "use a typical shop rate" is declined without naming a rate.